`message.content` holds the content blocks of a Claude API response, each with a `type`. The Python ticket routing example reads the reply by taking the first block whose type is `text`. The second argument to `next` is an empty string, which becomes the result when no block of that type exists.

```python
summary_and_intent = next(
    (block.text for block in message.content if block.type == "text"), ""
)
```